When an MCP server adds a file to a skill that a host already holds an entry for, the user SHOULD see "this skill changed and needs re-approval" and not a read error. The reason is that the file becomes readable only after the host refreshes the skill's entry, and the altered `resources` set revokes any persisted approval bound to the earlier content. SEP-2640, the Final Model Context Protocol Skills Extension proposal created 2026-04-23, performs the refresh with `skills/get`:

```json
{
  "jsonrpc": "2.0",
  "id": 5,
  "method": "skills/get",
  "params": {
    "uri": "skill://pdf-processing/SKILL.md"
  }
}
```